**Why a matching label can't authenticate a tool result**

A value that users can read offers no proof of where a piece of text came from. That describes the short label that Claude sometimes mentions in its responses or thinking while using async tools on the Claude Messages API. The API creates it, in the text it adds to results, so that each async call has a reference, and Claude alone makes use of it. It is distinct from the call's `id`, and application code neither supplies nor reads it. It shouldn't be treated as evidence that a result is real.